**A tool-enabled `sampling/createMessage` request in MCP**

`sampling/createMessage` is the Model Context Protocol (MCP) method by which a server asks the client's LLM for a generation. This tool-enabled example has `messages`, `tools`, `toolChoice` and `maxTokens` in its params:

```json
{
  "method": "sampling/createMessage",
  "params": {
    "messages": [{"role": "user", "content": {"type": "text", "text": "What's the weather like in Paris and London?"}}],
    "tools": [{"name": "get_weather", "description": "Get current weather for a city", "inputSchema": {"type": "object", "properties": {"city": {"type": "string", "description": "City name"}}, "required": ["city"]}}],
    "toolChoice": {"mode": "auto"},
    "maxTokens": 1000
  }
}
```

`toolChoice` is optional and is an object with a `mode` field. The receiving client must have declared `sampling.tools`. As of protocol version `2026-07-28` sampling is deprecated, and new implementations SHOULD NOT adopt it.